**Q: I've been writing prompts for a while, and my rule lists keep growing as I find new cases. What should actually go in a system prompt for Claude on Amazon Bedrock?**

Try a role in place of the rules. A system prompt, which tells Claude how to behave before it sees any user messages, can ask Claude to act like a particular type of professional, such as an AWS cloud support specialist. Claude then responds as that person naturally would.

This approach has several benefits. Claude gets guidance on how to respond consistently, and it adopts the mindset and constraints of the role you named. Responses stay focused and on-brand automatically. You also don't need to anticipate every possible scenario, which is the work that makes lists of do's and don'ts keep growing.